An OAuth authentication step on first use is what a person should expect when starting to work with incident.io from Claude through the marketplace plugin. That step belongs to the official incident.io MCP server. The server is included in the incident.io plugin, whose listing on claude.com notes the bundling with the words "OAuth on first use".